To have Claude Code know a project's coding standards, architecture decisions, preferred libraries and review checklists each time a session begins, write them into a markdown file in the project root. Claude Code loads that file whenever a session starts, and its name is `CLAUDE.md`. If the repository was already set up for other coding agents with an `AGENTS.md`, that existing file can serve instead, because Claude Code is able to read it as a substitute.